**Support-style reply: "Anthropic is still reading from our bucket after we set up EFS"**

*Question.* We configured Enterprise Frontier Safeguards (EFS) on a Claude Platform workspace with our own storage bucket. We see Anthropic writing to it and reading from it. Is human review still on, and does the bucket now hold everything?

*Reply.* The reads and writes are expected. EFS lets your organization bring its own storage and perform its own review, but automated safety monitoring continues. To run it, Anthropic's systems write your Sealed Safety Data into the bucket and later read it back.

That traffic doesn't mean that Anthropic's reviewers are involved. Anthropic Human Review, in which a specialized Anthropic team can look at monitoring findings, is always off in a workspace that uses EFS. A new workspace on Anthropic-managed storage differs, because review is on there by default. In your EFS workspace, a Safety Case goes to your own team for review in place of Anthropic's team.

Your storage is not the only place where data lives. Two kinds of data are stored by Anthropic:

- **Batches.** Anthropic stores them whatever the review setting, EFS workspaces included, and your team can't review batch requests. The Batch API is usable with review off only if your organization has no Legacy Zero Data Retention (ZDR) arrangement.
- **Claude Managed Agents sessions.** Anthropic stores the data of each session, prompts and responses included, and EFS doesn't cover it.

When you map your workloads, list batch jobs and agent sessions separately from other traffic in the workspace.